A reading specialist has watched children try to cram a whole word onto a gap barely wide enough for three letters. She wants fill-in sentences on her tiered worksheets to leave enough room for a child's handwriting.

In the `k12-lesson-differentiation` skill, which adapts a lesson into below, at and above proficiency-level versions for Claude for Teachers, a blank within a sentence counts as writing space for students, not as a placeholder. The skill therefore tells Claude to make each blank as long as the words that go there. One word gets about 2 inches. A phrase gets the rest of the line. Younger students get longer blanks. If the specialist's sentence asks for a single vocabulary word, the gap runs roughly 2 inches, and it runs longer on a page meant for her youngest readers.